**Question:** I noticed `allowed_callers` on several tools in the Claude Messages API and assumed I could put any string there, like my app's name. What does it actually accept?

**Answer:** It accepts a fixed set of values rather than free-form strings. The field is an optional array, and its allowed values are `"direct"`, `"code_execution_20250825"`, `"code_execution_20260120"` and `"code_execution_20260521"`. The same four values apply to the text editor tools (`text_editor_20250124`, `text_editor_20250429` and `text_editor_20250728`), to the web search tool `web_search_20250305` and to the web fetch tool `web_fetch_20250910`. Even a single value goes inside an array. This entry for the `tools` array of `POST /v1/messages` lists two of them:

```json
{
  "type": "web_search_20250305",
  "name": "web_search",
  "allowed_callers": ["direct", "code_execution_20260120"]
}
```